A deploy line, a threshold, the peak, or the anomaly a user asked about are the kinds of features worth marking directly on a chart. Marks that the reader did not need count as clutter. This test for annotations, based on whether they point at something that matters, is given to Claude by the graphing skill in the claude-tag-data-viz plugin of the anthropics/claude-tag-plugins repository.